Kwame, an engineering manager, wants Claude answering questions about his team's GitLab issues by Friday. Before booking time for the setup, he wants to know whether he can do it alone or needs colleagues on the call.

Setting up GitLab access for Claude Tag takes permissions in two systems:

- **In the Claude organization:** the Owner role or the Claude Tag Admin permission, which is needed to add a connector. Here the connector holds the GitLab token that Claude uses.
- **In GitLab:** permission to create a user, or a service account on tiers that offer it, and permission to add that account to the groups or projects Claude should reach.

If Kwame can create GitLab users but is neither an Owner nor a Claude Tag Admin, someone who holds one of those has to add the connector.